A score change that stands out in colour or bold on an eval hillclimb page for a Claude app is one that cleared noise; no other change is styled that way. Next to the score itself, the reader finds the interval or the words "within noise". Together these make up the plain-words noise rule for custom hillclimb results pages, the pages built beyond `report.html` to compare variants across rounds.